**Describing your own function to Claude**

To offer Claude a function of your own through the Claude API, you give it a label to call, a sentence on what the function does, and the shape of its arguments, including which ones are mandatory. In Python these go into one dict per tool under the keys `name`, `description` and `input_schema`. Collect the dicts in a list and hand that list to the `tools` parameter, as in `tools=TOOLS`.

```python
TOOLS = [
    {
        "name": "check_fraud_signals",
        "description": "Run SIU fraud-indicator scoring on a claim.",
        "input_schema": {
            "type": "object",
            "properties": {"claim_id": {"type": "string", "description": "Claim ID"}},
            "required": ["claim_id"],
        },
    },
]
```